Success in answering a Model Context Protocol (MCP) request is reported with an object that holds a `result` field typed as `Result`. That object must also state `jsonrpc: "2.0"` and include an `id` typed as `RequestId`; none of the three fields may be left out. The 2026-07-28 MCP schema calls this non-error reply `JSONRPCResultResponse`.

```typescript
interface JSONRPCResultResponse {
  jsonrpc: "2.0";  // required
  id: RequestId;   // required
  result: Result;  // required
}
```